A data journalist has already updated her tool definitions so that Claude's scripts can pull election spending records. Her request code is unchanged from the earlier version of the agent, and she wonders whether it needs editing too.

It does. Programmatic Tool Calling (PTC), where Claude writes code that calls tools in the code execution environment, requires the beta messages API, according to the Claude Cookbook tutorial of November 24, 2025. In the Anthropic Python SDK (the tutorial requires version 0.72 or later) that means `client.beta.messages.create`, with `"advanced-tool-use-2025-11-20"` added to `betas`:

```python
response = client.beta.messages.create(
    model="claude-sonnet-4-6",
    max_tokens=4000,
    tools=ptc_tools,
    messages=messages,
    betas=["advanced-tool-use-2025-11-20"],
)
```

Here `ptc_tools` holds her tool definitions with `allowed_callers` set, plus the code execution tool. A stateful workflow also passes the container ID with later requests.